**How does `/context` get its tool token numbers when I run Claude Code on Bedrock? Is it just a local estimate?**

For tools, no. When Claude Code is connected through Amazon Bedrock, the `/context` command takes the tool schemas, meaning the definitions that describe each tool, and sends them to the Amazon Bedrock count-tokens API. That request is how it produces the token count shown for each tool group.

Because the figures depend on Amazon Bedrock accepting the request, a rejection shows up in the display. Claude Code versions before v2.1.196 sent schemas with fields that the count-tokens API doesn't accept, and every tool group showed 0 tokens. If you see that, update to v2.1.196 or later.